**The edit round trip in Claude's text editor tool**

Claude's text editor tool lets the model view and modify text files, but the developer's application carries out every file operation. A single edit takes two Messages API calls.

In the first call, Claude asks for the change. Suppose `claude-opus-5-6` has found a missing colon in `primes.py`. Its response carries `stop_reason: "tool_use"`, and its content includes a `tool_use` block with an `id`, the tool name and an `input` object that describes the edit:

```json
{
  "type": "tool_use",
  "id": "toolu_01PqRsTuVwXyZAbCdEfGh",
  "name": "str_replace_based_edit_tool",
  "input": {
    "command": "str_replace",
    "path": "primes.py",
    "old_str": "    for num in range(2, limit + 1)",
    "new_str": "    for num in range(2, limit + 1):"
  }
}
```

At this point the file has not changed. The application swaps `old_str` for `new_str` on disk, then reports the outcome in a second call. The report is a `tool_result` block placed inside a message whose role is `user`, and its `tool_use_id` repeats the `id` that Claude sent:

```json
{
  "role": "user",
  "content": [
    {
      "type": "tool_result",
      "tool_use_id": "toolu_01PqRsTuVwXyZAbCdEfGh",
      "content": "Successfully replaced text at exactly one location."
    }
  ]
}
```

The `stop_reason` field shows where the conversation stands. In this syntax-fix workflow, the response that asks to `view` the file and the one that asks for `str_replace` both stop with `"tool_use"`, meaning that the application has a command to run. The last response from `claude-opus-5-6` is plain text explaining the missing colon at line 19, and it stops with `"end_turn"`.